**Reviewing a PR: the Go struct we send as Claude's output schema has a `map[string]string` field called specs. Okay to approve?**

Ask for a change first. With Claude structured outputs, which make the response follow a JSON schema, each object should have all of its keys listed in that schema. A map type names no keys, and neither does a dictionary or record type in other languages, so Claude is given nothing to fill in.

If the specs are known in advance, replace the map with a nested struct that names them:

```go
type Specs struct {
	Color    string `json:"color"`
	Material string `json:"material"`
}
```

When the keys can't be known ahead of time, that's a separate case, covered under "Objects with arbitrary keys" in the structured outputs schema rules. Passing a struct as the schema is in beta in the Go SDK.